**Q: My Managed Agents session reported an error with retry status `exhausted`. Is the whole session gone, along with the messages I had queued?**

Only the turn is lost. In Managed Agents (beta, Claude API), a `session.error` whose `retry_status` type is `exhausted` means this turn is dead, the session returns to idle and you may send a new prompt. User messages that the agent has not yet read stay queued for a later turn.

Sessions with `async_tools` enabled are an exception: such a session can stay `running` with no time limit instead of going idle. You can send a new prompt before it goes idle, but doing so can end open tool calls. The session can also go idle with `requires_action` if a tool call still waits on you.